**Q: Getting a `400` from Claude Managed Agents memory store requests on Claude Platform on AWS. Body looks fine. Where should I look?**

Check your beta headers. Memory store calls return a `400` when `agent-memory-2026-07-22` and `managed-agents-2026-04-01` arrive together. That rejection applies on Claude Platform on AWS, on the Claude API, and on Claude Models on Google Cloud (Anthropic managed).

If your code sets headers explicitly, the fix is a swap: on memory store calls, send `agent-memory-2026-07-22` and drop `managed-agents-2026-04-01`. Leave session endpoints on `managed-agents-2026-04-01`.

Amazon Bedrock has its own rule. Memory store requests there carry only `managed-agents-2026-04-01`, and `agent-memory-2026-07-22` should not be sent. Memory stores are in beta on all four platforms.